Priya leads platform engineering at a logistics company where forty developers use Claude Code. Each of them keeps a copy of the company's model provider key on a laptop, and she tracks spending in a spreadsheet that she fills in by asking around. She wants one spot where she can see who used what and cap it.

A gateway fits this need. For Claude Code, a gateway is a proxy that the organization itself runs between Claude Code and the model provider. Developers stop holding provider credentials and authenticate to the gateway instead. As a result, authentication, usage tracking, budgets and audit logging all happen in a single place under the company's control. Priya can deploy Claude apps gateway, the self-hosted gateway included in the `claude` binary, or use an LLM gateway her company already runs.